**Q: Claude Code runs fine against Microsoft Foundry on my laptop, and now I'm about to hand it to about forty developers. Anything I should do first?**

Pin your model versions before the rollout. That advice holds for anyone deploying Claude Code on Microsoft Foundry to multiple users. Pinning means setting each model variable, such as `ANTHROPIC_DEFAULT_OPUS_MODEL` for an Opus model, to the name of a deployment you created. Without it, aliases such as `sonnet` and `opus` resolve to Claude Code's built-in default for Microsoft Foundry, which can lag the newest release and may not yet be available in your account. If your resource has no deployment for that default, Claude Code switches to an older model or the request fails.